**Our team has been reading through the actor types in Anthropic's Compliance review API. For federated actors, the cloud they called from is either AWS or GCP, correct?**

Yes, those are the two options. Anthropic's beta Compliance review API describes the cloud account that a federated actor called from with the type `BetaComplianceReviewFederatedActorProvider`, and it is either `BetaComplianceReviewAWSProvider` or `BetaComplianceReviewGCPProvider`. A federated actor, `BetaComplianceReviewFederatedActor`, is one of the four kinds of actor that a message can be attributed to, alongside user, API and service account actors. The provider type concerns only the federated kind and identifies the AWS or GCP account behind its call.